An editor-facing newsroom tool gives its main agent an MCP server that can publish articles. The developer trimmed the saved fact-checking helper down to a search server, then learned that helpers invented on the fly could still publish.

In Claude Managed Agents (beta), those are inline agents. They have no agent definition, so they use the MCP servers and tools of the agent that the session runs, and declaring fewer servers cannot narrow them as it does a predefined (saved and listed) agent. To allow only listed agents, disable `inline_agents` under both `subagents` and `workflows`, and list at least one agent in each; an empty list fails with a 400 error.

```python
multiagent={
    "type": "multiagent_20261001",
    "subagents": {
        "type": "enabled",
        "inline_agents": {"type": "disabled"},
        "predefined_agents": [{"type": "agent", "id": fact_checker.id}],
    },
    "workflows": {
        "type": "enabled",
        "inline_agents": {"type": "disabled"},
        "predefined_agents": [{"type": "agent", "id": fact_checker.id}],
    },
}
```

That Python argument uses the `multiagent_20261001` type, which is not available on Amazon Bedrock.